**Our scanners have piled up a huge backlog of alerts and honestly nobody knows where to start. Can the Claude Security plugin help sort through what we've already got?**

It can, through the triage feature that Anthropic announced in beta on Nov 24, 2026. You give the Claude Security plugin for Claude Code the findings from your existing scanners as a file in the SARIF format. The plugin checks each finding and returns the ones it judges valid, arranged in fix order.

Anthropic attaches two cautions. Check the findings that the plugin rejects, rather than looking only at the list it returns. Also, use only a findings list that comes from a source you trust.